Yesterday, a museum's exhibit browser rendered normally inside Claude Desktop. This morning a contractor added one metadata field in preparation for a sign-in flow, and now an error appears where the browser used to be. The same thing happens on the web.

The exhibit browser is an MCP App, an interface that Claude renders for a connector's tool call, and the new field is `_meta.ui.domain`, which lets conversations share one sandbox origin. Claude validates that value against the connector URL. When validation fails on the web or in Claude Desktop, Claude shows an error instead of rendering the app.

The contractor should confirm that the value is exactly `{hash}.claudemcpcontent.com`, with `{hash}` being the first 32 hexadecimal characters of the SHA-256 digest of the exact URL configured for the connector. If the connector is a local stdio server, the field isn't available at all.